An agent that has been working through a lengthy task with Claude can accumulate more history than the context window holds. Summarizing the older part automatically as the limit approaches lets the task run further, because the effective context length grows. Claude Platform calls this compaction. When the summary is triggered by input tokens reaching a threshold set on the request, the variant is threshold compaction, the automatic form, which is in beta.